**Self-test for operators, with answers**

All four questions concern self-hosted Claude Managed Agents. The egress gateway is its `cma-egress` proxy, which sits between sandboxes and the internet.

**1. An agent's shell command must call `api.github.com` with a token, yet the token shouldn't be inside the sandbox. What do you use?**

An environment variable credential. The sandbox gets only a placeholder. On requests to the hosts that the credential lists, the gateway puts in the real value. The gateway has to be on.

**2. The deployment runs on Docker Compose. Which commands turn the gateway on for that host?**

Run these in the directory that holds `docker-compose.yml`:

```bash
echo 'CMA_EGRESS__ALLOWED_HOSTNAMES=api.github.com' >> .env
echo 'COMPOSE_FILE=docker-compose.yml:docker-compose.egress.yml' >> .env
docker compose up --build -d
```

Line one is the comma-separated list of hosts the gateway connects to, and line two loads its Compose file.

**3. On Kubernetes, Prometheus stopped collecting server metrics after the server chart upgrade that enabled the gateway. Why?**

The upgrade added a network policy over the servers' pods that closes port 9464, the metrics port. Set `server.telemetry.prometheus.scraper.namespace` in `cma-server-values.yaml` to the namespace where Prometheus runs. One exception applies: with `egressGateway.ownAPIPortPolicy: true`, the setting that preserves your own limit on API port 8400, you allow the scraper on 9464 in your own policies instead.

**4. The server writes vault credential secrets to AWS Secrets Manager through its `secret_store` section. A colleague changes `region`. What happens?**

The server can't find the secrets it wrote earlier until the old value returns. The same follows from editing `type`, `prefix`, `project`, `vault_url`, or HashiCorp Vault's optional `mount` and `namespace`, from pointing `address` at another Vault, and from removing `secret_store`. These settings should be decided once.